**A warning that billed classifier requests will stop being a fallback in Claude Code**

Actions that Claude Code checked by falling back to billed classifier requests were set to be handled differently later: each one would be put to the user as a question or denied. Claude Code 2.1.327 (November 17, 2026) announced this ahead of time, stating that an upcoming release takes the fallback away. The announcement appeared in the fallback notice of auto mode.